**My lead only wants to know whether this week's news changes how we build things. Will a Field monitor brief answer that, or is it a link dump?**

The prompt asks for that answer directly. In the Field monitor quickstart for Claude Managed Agents, findings are clustered by theme, not by source, and every cluster gets three parts: a one-paragraph synthesis, the 2-3 strongest sources, and a "so what" line. That last line says whether the theme changes how a builder should work today or is lab-only.

Cluster names are meant to carry information too. The agent is told to name each one by its claim or shift, such as "inference-time scaling beats more params for reasoning", and to avoid labels like "5 papers about o-series models".